`runc.yaml` holds the Kubernetes RuntimeClass that runs self-hosted Claude Managed Agents sandboxes under `runc`, the standard container runtime. Both the class name and the handler are `runc`, and the `scheduling` block targets the reserved sandbox nodes.

```yaml
apiVersion: node.k8s.io/v1
kind: RuntimeClass
metadata:
  name: runc
handler: runc
scheduling:
  nodeSelector:
    cma.anthropic.com/sandbox-node: "true"
  tolerations:
    - key: cma.anthropic.com/sandbox-node
      operator: Equal
      value: "true"
      effect: NoSchedule
```

Create the class in the cluster with this command:

```bash
kubectl apply -f runc.yaml
```